**`$.process.run` in the Claude Code `diff` mod**

`$.process.run` is one of the calls that the Claude Code `diff` mod makes on `$`, the object passed to each of a mod's hook functions `($, e, next)`. The mod, which draws the `/diff` pane of uncommitted changes, uses this call for a single program, git, and runs it read-only. Two further version-control calls sit alongside it: `$.vcs.detect` and `$.vcs.diff`. At `session.start`, the mod asks `vcs.detect` for the git root that its directory is under.